**Is deleting through the Compliance API throttled any differently from reading?**

Two deletes are, both in the new projects experience. These count against a delete budget for your parent organization, on top of the shared limit of 600 requests per minute:

```text
DELETE /v1/compliance/apps/projects/{project_id}
DELETE /v1/compliance/apps/chats/files/{claude_file_id}
```

The first counts when the project is in the new projects experience, and the second when the file belongs to such a project. A 429 from the delete budget carries a `retry-after` header of `1`. Read that as the shortest time to wait, not as a promise that capacity returns in one second. If the 429 repeats, switch to exponential backoff.